Priya leads application security at a logistics company. Her developers use an automated reviewer on pull requests, and they keep dismissing warnings that make no sense for the way the company builds software. She wants the tool to judge findings against her organization's reality.

The Claude Code Security Reviewer GitHub Action, from the repository anthropics/claude-code-security-review, has an input for this: `false-positive-filtering-instructions`. A false positive is a reported finding that is not a real vulnerability. The input exists because every organization has its own security requirements, technology stack and threat model. Priya writes her own criteria in a text file and points the input at it:

```yaml
- uses: anthropics/claude-code-security-review@main
  with:
    false-positive-filtering-instructions: .github/false-positive-filtering.txt
```

The repository's README recommends the Claude Security plugin's GitHub Action instead of this action.